# Field notes for auditors: what a Claude Tag domain export can't tell you

An access audit of Claude Tag often starts with `GET /domains`, which lists a Bundle's domain entries, the rules that allow or block requests to matching hosts. The endpoint is part of the Claude Tag API, a beta for Claude Enterprise organizations only. The list includes entries whose `read_only` field is `true`, and those deserve separate handling.

**Why the flag is set.** The entry holds a setting that the API has no way to write. A condition, a priority of its own, and an approval requirement are three examples. Only the first is visible, in `match.condition`.

**Gap one: position.** In an environment that Anthropic hosts, Agent Proxy checks Bundles level by level: Slack channel, workspace, Slack defaults, then wider attachments such as the organization. An entry with its own priority sits at a different place in that order of precedence, and the API neither sets nor shows the priority. A finding such as "the channel's allow entry wins" is provisional when a read-only entry also matches the request.

**Gap two: intent.** An entry that requires approval is returned with a block action, and it refuses requests just as a block entry does. Nothing in the response separates it from any other read-only block entry. Record such rows as "block, possibly approval-gated", not as a confirmed outright ban.

**Remediation.** A script can't fix a finding on a flagged entry. `POST /domains/{domain_id}` and `DELETE /domains/{domain_id}` both answer `400` with `domain_read_only`. Keep these entries in the report, since the API reads them normally, but leave them out of any automated list of updates or deletions.